**Side by side: how `web_search` and `web_fetch` react to an off-limits host**

The two web tools in Claude Managed Agents respond in different ways when a host is out of bounds, and code that reads session events should expect both patterns.

| Situation | `web_search` | `web_fetch` |
|---|---|---|
| Host is outside the tool's own domain list | Results are silently omitted | `agent.tool_result` with `is_error: true`, content naming `url_not_allowed` |
| `limited` networking, host not matched by `allowed_hosts` | Results from that host are omitted | Error result |
| `limited` networking, `allowed_hosts` lists no hosts | No search result is returned | No page is returned |

The first row concerns the tool's `allowed_domains` or `blocked_domains` list, set in the agent's toolset configuration. The other rows concern the environment, where `limited` networking applies its `allowed_hosts` list to the web tools.

A fetch asks for one URL, and a refusal is visible: the agent gets an error result. A search returns a set of results, and filtering shortens that set. Because the tool's own list drops results silently, a thin answer from `web_search` may come from the filter even when relevant pages exist.

Take an agent whose environment was created with `limited` networking and no hosts in `allowed_hosts`. Enabling both web tools yields nothing, whatever their own lists permit. Adding `arxiv.org` to `allowed_hosts` removes the environment's restriction for that host. It also opens `arxiv.org` to the sandbox, because a host added for the web tools is reachable from there too. Weigh that consequence for each host before adding it.